An `@` after the host in certain URLs stops the server from starting when self-hosted Claude Managed Agents is upgraded from 0.16.0 or earlier. In the server's `ANTHROPIC_BASE_URL`, its AWS endpoint, or a credential profile's `base_url`, write the character as `%40`. An `issuer_url` is handled differently: get an address without an `@` after the host from your identity provider.